**CMEK in EFS on Google Cloud: scope and side effect**

CMEK stands for customer-managed encryption key, an optional part of Enterprise Frontier Safeguards (EFS, beta) for platforms serving Claude from Google Cloud. Disabling the key cuts off access to the records, which are the encrypted copies of prompts and responses. The side effect is significant: end customers' requests stop too. The key's protection doesn't extend to Safety Cases or to the readable text copies of flagged prompts and responses, since those rely on the bucket's own encryption.